Noor builds a virtual showroom in Unreal Engine, and her client wants visitors to join a live video call from inside the scene. Half her team writes code, and the other half works only in the engine's visual scripting. She wonders whether there is guidance for both groups.

The partner-built Zoom plugin, a Claude plugin in Anthropic's knowledge-work-plugins GitHub repository, includes a Meeting SDK Unreal Guide. Its scope is integrating the Unreal Engine wrapper for the Zoom Meeting SDK, and that wrapper is exposed through both C++ and Blueprint. Noor's programmers fall under the C++ side, and her visual scripters fall under Blueprint.

The guide sits in the repository at this path:

```
partner-built/zoom-plugin/skills/meeting-sdk/unreal/unreal.md
```

It holds a scope statement, a validation snapshot and three points of practical guidance.